**`BASH_DEFAULT_TIMEOUT_MS` in Claude Code**

`BASH_DEFAULT_TIMEOUT_MS` is the variable that the Claude Code changelog names for customizing how long-running bash commands are handled. It appears in the notes for version 2.0.19, which changed the behavior: Claude Code began moving long-running bash commands to the background automatically instead of killing them. The changelog calls this auto-backgrounding.